Screenwriters using a script-feedback service pay for a review with a fixed spending ceiling. One writer, deep into notes on act three, types a follow-up question and gets a generic failure. The agent session has spent everything it was allowed.

Once a Claude Managed Agents session with async tools (beta, header `managed-agents-2026-04-01`) reaches its budget, the API rejects a `user.message` event with status 400. To get the writer's question through, the service has two options: raise the session's budget or remove it. After either change, it sends the message again.

When raising it, remember that a budget's amount is in cents, so "500" means $5. A 400 on a message has other possible causes too, such as an inference geography that the workspace doesn't allow, so confirm that the budget is the one at fault.